**`BetaManagedAgentsTriggerContext`**

`BetaManagedAgentsTriggerContext` is a type in the Deployment Runs reference of the Claude API beta. It describes what triggered a deployment run and carries trigger-specific metadata. The type is a union, meaning that a value takes the form of one of its two member types:

```
BetaManagedAgentsTriggerContext = BetaManagedAgentsScheduleTriggerContext or BetaManagedAgentsManualTriggerContext
```

The two members are `BetaManagedAgentsScheduleTriggerContext` and `BetaManagedAgentsManualTriggerContext`. Their names match the two trigger types defined for deployment runs, `"schedule"` and `"manual"`.